# Self-Test: Does It Apply to Claude Fable 5.1?

Several Claude Platform rules hold for some models and not for others. Decide on each answer before reading it.

**1. A spreadsheet prices every prompt cache read at 10% of base input. Is it right for Claude Fable 5.1?**
No. Ten percent is the general rate, but Claude Fable 5.1, Mythos 5.1, Fable 5.2 and Mythos 5.2 charge 2.5%, and Claude Opus 5.6, Opus 5.5, Sonnet 5.6 and Sonnet 5.5 charge 5%.

**2. Which of Claude Sonnet 4.6, Claude Haiku 5.5 and Claude Fable 5.1 is not listed for 300k output tokens?**
Claude Fable 5.1. The `output-300k-2026-03-24` beta header works on the Message Batches API with Claude Opus 5.5, 5, 4.8, 4.7 and 4.6, Claude Sonnet 5.5, 5 and 4.6, and Claude Haiku 5.5. Fable 5.1 has a maximum of 128K output tokens on the synchronous Messages API.

**3. Does a higher price mean a later knowledge cutoff?**
It does not. The reliable knowledge cutoff, the date through which knowledge is most extensive and reliable, is June 2026 for Claude Fable 5.1, Fable 5.2 and Haiku 5.5. It is October 2026 for Claude Opus 5.6 and Sonnet 5.6, both cheaper than the Fable models.

**4. Among those five models, which lacks the "always on" label for adaptive thinking?**
Claude Haiku 5.5, which is listed simply as adaptive.

**5. Can anyone who uses Claude Fable 5.1 also use Claude Mythos 5.1?**
No. The two share capabilities, specifications and pricing, but Mythos 5.1 is limited to organizations verified through an Anthropic verification program such as the Cyber Verification Program. An organization applies to the program for its use case or contacts its Anthropic, AWS or Google Cloud account team.